Priya runs builds on a shared lab machine where every Claude Code session is launched with `--restricted`. A long refactor is slowing the machine down, so she tries to hand it to a session that runs remotely, and gets:

```text
Cloud sessions cannot be created from a --restricted session: they would not enforce it.
```

This refusal is deliberate. A cloud session would run outside the restricted process, so it wouldn't enforce restricted mode. Claude Code therefore refuses to create cloud sessions from any session started with `--restricted`, a flag available from v2.1.248.

Priya doesn't need to look for a half-created remote job. The check happens on the client, before Claude Code contacts the server, so no cloud session exists. She can run the refactor locally in the restricted session.